**What does an ops lead get from the Claude for commerce merchant agent first thing in the morning? And can it explain a bad week?**

For the morning, there is a daily digest of what needs attention, including low stock, slow movers, and order exceptions. For the bad week, the merchant agent in the open-source Claude for commerce blueprint explains why a metric moved, identifies which segment drove the movement, and reports pace against a comparable period. You can also use an optional component called the analysis delegate, which runs queries for this kind of investigation. Its queries are read-only, and they run under a time and size budget.